`setup.skip` is a value to override briefly when a reused Argo CD Application installs the MCP tunnel that replaces a compromised one in Claude Enterprise. Write down its current value first, then set:

```yaml
setup.skip: false
```

Leave it that way until the first sync succeeds. After that, put your recorded value back and restore automated sync, which was turned off when the old tunnel stack was stopped.